# Pull request description: harden the `write_file` streaming loop

**Context.** Our agent calls the Claude API with `claude-opus-5-6` through a hand-written Python loop. That pattern is meant for our case only: no tool runner, and per-token streaming with tools. The `write_file` tool sets `"eager_input_streaming": True`, as every user-defined tool in such a loop should, so that its input arrives while it is generated. With that flag the server no longer validates the input, and we had no checks of our own.

**Changes.**

1. `try`/`except ValueError` now encloses the `with client.messages.stream(...)` block and its event loop. It used to guard only `stream.get_final_message()`, but JSON that the SDK cannot parse at all raises from the stream iterator. The turn is re-issued, with a cap on consecutive failures.
2. We check `stop_reason == "max_tokens"` before running the tool. The SDK's parser is tolerant and returns a partial object for truncated input without raising.
3. The parsed input is validated, because malformed JSON can come back as a silently truncated object.
4. The target path is confined to the project root.

```python
from pathlib import Path

ROOT = Path.cwd().resolve()

def checked_target(args: dict) -> Path:
    for key in ("path", "contents"):
        if not isinstance(args.get(key), str):
            raise RuntimeError(f"missing or invalid {key}")
    target = (ROOT / args["path"]).resolve()
    if not target.is_relative_to(ROOT):
        raise RuntimeError("path leaves the project root")
    return target
```

**Why item 4 is separate from item 3.** The value `"../../notes.txt"` is a valid string and satisfies the schema, yet it points outside the project. Schema validation says nothing about where a path leads, and a `path` chosen by Claude is untrusted model output.